The key policy in the CloudFormation template for Enterprise Frontier Safeguards (beta) customer-owned storage does two jobs for the bucket's KMS key. It lets your own AWS account administer the key. It also lets Amazon S3 call `kms:GenerateDataKey` for this account and this bucket, so that S3 Inventory can deliver its daily reports. When you create the key with your own tooling, copy this policy from the template, which the Claude Console's **Connect storage** dialog provides.